Your app can become responsible for security checks that it expected a library to handle. In the Sign in with Claude beta, this happens when you substitute your own token request for the one that an authentication library provides: the library might then stop checking `state` and `iss` on the callback (Step 2) and stop validating the ID token and its signature (Step 4). If so, the app has to perform both steps itself. Any library might do this, and one that does is NextAuth.js v4.